An API key from the session's organization (the Claude organization that runs a Claude Managed Agents session, workspaces included) avoids only part of the Claude API restrictions on cloud sandboxes with `limited` networking. With such a key, reading a session from sandbox code is not affected. Deleting a memory store with that same key still fails, since it is one of the calls that fail with a key from any organization. Managed Agents is in beta.